Stop before creating the workspace, look at the bucket's **Test setup** result, and bring in the Anthropic account team if the result was a pass. Those are the actions for one specific situation with the beta Enterprise Frontier Safeguards on Claude Models on Google Cloud (Anthropic managed): the feature's card can't be selected as you create a workspace in the Claude Console, and your organization has a Legacy Zero Data Retention (ZDR) arrangement.